A backend engineer at a software company is reviewing a colleague's pull request for the service that issues tokens for shared browsing sessions. He wants to check that the token carries the expected fields with the right names.

The Zoom plugin's get-started guide for the Zoom Cobrowse SDK, in Anthropic's knowledge-work-plugins repository, gives him something to compare against. Its example JWT (JSON Web Token) payload contains six fields: `user_id`, `app_key`, `role_type`, `user_name`, `iat` and `exp`.

```javascript
const payload = {
  user_id: userId,
  app_key: SDK_KEY,
  role_type: roleType,  // 1 = customer, 2 = agent
  user_name: userName,
  iat: iat,
  exp: exp
};
```

The `app_key` field is set to the SDK Key, while the SDK Secret stays out of the payload and is used to sign it. In the example, `iat` is the current time in seconds and `exp` is one hour later.